RAINN (the Rape, Abuse & Incest National Network) follows one guiding principle as it adopts Claude across its operations: AI's role is to connect survivors with human support faster, not to replace people. CTO William Bondurant put it this way: "We're not putting a bot up to triage people. Our mission is to put a survivor in contact with a trained human. Everything Claude does at RAINN is on the way to that connection, not in place of it."